Ravi, a student, scribbled down the ID of a Claude Code conversation he had in his terminal about a compiler assignment. Typing it back gives `No conversation found with session ID: <session-id>`, and he no longer remembers which of his course folders he was working in.

For an interactive session like this one, Claude Code's session picker lets him choose from a list without typing an ID. He opens it by leaving the ID off:

```bash
claude --resume
```

Inside the picker, pressing `Ctrl+A` widens the list to every project on this machine, and he selects the session there. The picker has a limit: sessions created with `claude -p` or the Agent SDK aren't listed, so for those the ID has to be checked against the `session_id` that the original run printed.